A high school music teacher has four free days after a choir festival and would like help finding tours from inside Claude, the assistant she already uses for lesson notes. She wonders whether a tour-booking company offers an add-on for it.

One does. GetYourGuide is listed as a plugin in the Claude marketplace on claude.com, under the tagline "Book Tours & Activities". A plugin here is an add-on from a partner company that can be added to Claude. To set it up, she opens the listing at https://claude.com/marketplace/plugins/getyourguide and selects "Add to Claude", which opens in a new tab. The tagline tells her what the plugin is for: booking tours and activities, which matches what she wants for her free days.